Late one evening, a home care worker is typing into a support chat about a serious problem with her employer, and she starts to feel she needs a real person. Ask Aya, the National Domestic Workers Alliance's (NDWA) AI support tool built on Claude, has a path for that moment. According to Laura Liibbe, NDWA's senior director of product, the organization has a fully staffed worker experience team. When someone reaches a point in a high-stakes situation, Ask Aya can say in the chat, "this is a referral, but also contact our team for 1:1 help." The worker therefore gets two things: a referral, and an invitation to reach NDWA's own staff for one-on-one support. Liibbe said NDWA then connects with the individuals based on those referrals.